**Finding out which label was added to which email**

A script that responds to labeling needs two pieces of information: the message and the label. The email-agent demo in `anthropics/claude-agent-sdk-demos` wraps both in one object of type `{ email: Email, label: string }` and hands it to the listener's TypeScript handler along with a `ListenerContext`. Code then writes `data.label` to see the new label and `data.email.subject` or `data.email.messageId` to reach the message. The event that delivers this shape is `email_labeled`.

```typescript
export const config: ListenerConfig = {
  id: "workflow_router",
  name: "Workflow Automation Router",
  enabled: true,
  event: "email_labeled"
};
```